**How do I switch permission modes in Claude Code without digging through settings?**

Press **Shift + Tab**. Permission modes decide which actions Claude can take without asking, and each press moves to the next mode in this order:

`auto → manual → acceptEdits → plan`

In auto mode, where new terminal and VS Code sessions start by default, Claude works without routine prompts while a classifier checks actions such as shell commands. Manual mode asks before most edits, commands or network access. Accept Edits auto-approves file edits but still prompts for shell commands, and plan mode is read-only. The cycle includes `bypassPermissions` only when that mode is enabled, so you won't see it otherwise. Shortcuts differ slightly across terminals and IDEs, and `?` lists yours.